**Q: We just got an attendee list back from an event. Could Claude, with the Common Room plugin, sort out which ones are worth pursuing?**

The Common Room plugin's `prospect` skill does this. You paste the list, the skill qualifies it against your ICP (ideal customer profile), and you can save the fits to a segment. "Qualify this attendee list" is one of its trigger phrases.

The skill tells net-new companies, represented as ProspectorCompany, apart from existing accounts, represented as Organization, and Prospector firmographics fill in the net-new results. It also supports iterative refinement, so you can adjust a search over several turns, and lookalike search, which you request with wording such as "find companies like [X]".